**Finding where a workspace rate limit comes from**

A rate-limit number alone does not show whether it was set for one workspace or taken from the organization. When limits are read with the Anthropic Terraform provider's `anthropic_workspace_rate_limits` data source, that origin is reported next to every limiter `value`, using an `organization` attribute and a `workspace` attribute. Both belong to a read-only nested object whose schema path is `items.limits.source`. Setting `include_inherited` to `true` lists inherited limits as well, each marked by that object.

```hcl
data "anthropic_workspace_rate_limits" "all" {
  workspace_id      = var.workspace_id
  include_inherited = true
}

output "limit_origins" {
  value = data.anthropic_workspace_rate_limits.all.items[0].limits[*].source
}
```